**On Windows I put my own `powershell.exe` first on PATH, but Claude Code picks the System32 one. Why?**

That follows from a start-up change in Claude Code 2.1.327 (November 17, 2026). On Windows machines that have no Git Bash and no `pwsh` on PATH, Claude Code began checking PowerShell's standard install locations at once, which shortened start-up time. As a consequence, the `powershell.exe` in System32 wins over a copy that sits earlier on PATH, so PATH order no longer decides between those two. The condition matters: this change was made for the setup where both Git Bash and a `pwsh` on PATH are missing.